**A second client of mine joins a remote session and sends its own hooks. `hooks_applied` comes back `false`. Bug?**

That is the intended behavior. In the TypeScript Agent SDK (v0.3.238 or later), `hooks_applied` in `SDKControlInitializeResponse` says whether Claude Code registered the hooks sent with an `initialize` request. A repeated initialize sent to a remote session gets `false`, meaning the hooks were ignored, so that a client joining later can't overwrite the hooks the first client registered.

You get `true` in two cases. One is the first initialize of a session. The other is a repeated initialize sent over the CLI's stdin, and there the newly sent hooks replace whichever hooks were registered before.